A developer of a spreadsheet formula assistant finds Claude's answers too hasty on nested formulas. He has spent a week rewording the system prompt with pleas to slow down, and he has never touched any other setting.

He started with the second control. Under adaptive thinking on Claude Platform, where Claude determines per request whether to reason, effort is the main control and should be set first. The levels are `low`, `medium`, `high`, `xhigh` and `max`, and each changes how often Claude thinks and how deeply. Prompt guidance comes afterward, for cases where Claude still thinks too little or too much at the chosen level.

One limit applies to his code. No effort level guarantees a thinking block, the response block that holds reasoning. Even at `max`, the formula assistant has to accept responses that contain none.